Teams reaching Claude through Microsoft Foundry, Claude Models on Google Cloud (Anthropic managed or Google managed), Claude Platform on AWS, Amazon Bedrock, Amazon Bedrock (bedrock-runtime) or the Claude API can all ask for replies that match their own JSON schema. The feature they share is structured outputs, and its status on every one of those platforms is stable.